**Prompt review: asking Claude for volunteer role descriptions**

*Draft under review:*

> Write volunteer role descriptions for my reading nonprofit.

**Comment 1: the roles are unnamed.** The example prompt in Claude Academy's volunteer management use case names each position with a short note on its work. Claude's output in that example covers exactly those positions: Reading Tutors, Reading Buddies, Event Coordinators and Administrative Volunteers. Each description states the purpose, key responsibilities, time commitment, qualifications, training requirements and benefits.

**Comment 2: program facts are missing.** The Academy prompt supplies them plainly:

> Our volunteers range from college students to retirees. Most commit 2-4 hours per week. We require background checks for all roles and role-specific training. We serve 200 students across 3 schools.

**Comment 3: nothing ties the output to this organization.** To get documents that fit your needs and brand, give Claude the organization's name, mission and program overview, the volunteer roles and their responsibilities, and current volunteer numbers with the populations served. Include training requirements, background check policies and your current background check providers. Describe communication preferences and organizational culture, and share branding, logos or style guides if you have them. The Academy example provides PDFs of an organizational overview and of a volunteer handbook with role descriptions.

**Comment 4: no quality bar is set.** The Academy prompt closes by asking for clear formatting and a warm but professional tone, and adds: "Make these documents detailed enough to use immediately without extensive revision."